`Model`, `TextBlockParam`, `ContentBlockParam` and `CacheControlEphemeral` are non-beta types in the Claude API Java SDK, and so is the family of classes named `StructuredMessage*`. Every one of them is imported from `com.anthropic.models.messages`. That package serves `client.messages()`; the beta path, `client.beta().messages()`, relies on `com.anthropic.models.beta.messages` instead.

```java
import com.anthropic.models.messages.CacheControlEphemeral;
import com.anthropic.models.messages.ContentBlockParam;
import com.anthropic.models.messages.Model;
import com.anthropic.models.messages.TextBlockParam;
```